Credential updates in the Claude Tag API (beta, Claude Enterprise organizations only) edit a credential held by a Claude Tag Bundle, which is how Claude gets access to outside services from Slack. An update can rotate the secret or change the name, the hosts, or the paths. It is a partial change: a field that the request omits keeps its current value. Lists follow a stricter rule, because a list in the request replaces the stored list entirely instead of being merged with it. Some updates, such as adding a host, must include the secret as well.